Step 4 of the tres-ledger-link skill, in the TRES Finance plugin for Claude Code, is a 10-point validation checklist. The skill instructs Claude to walk each generated TRES Finance ledger URL through it and to fix any rule that fails before handing the link over. Among the checks: the path must be exactly `/ledger`, with no tab suffix and no `?id=...`; spaces must be URL-encoded, so `Custom date` becomes `Custom%20date`; and the URL must contain only filters the user asked for.